**My understanding is that plan-payroll won't press the payroll button even if I tell it to. Is that right?**

That's right. The plan-payroll skill, from Anthropic's Small Business plugin, instructs Claude not to submit payroll under any wording of the request. Its rule reads, "The chain stages; the owner submits," and it holds even when the owner asks Claude to go ahead. With Gusto connected, for instance, the approved inputs are written with `update_payroll`, and `run_payroll` is never called. Overdue-invoice reminders follow a different rule, since Claude can send those once permitted. They remain drafts until the owner approves sending, either one reminder at a time or as a batch the owner names.